`/draft-offer`, the offer-letter command in Anthropic's HR plugin, asks the user for six inputs. They are the role and title, the level (Junior, Mid, Senior, Staff, etc.), the location, the compensation (base salary, equity, and a signing bonus if applicable), the start date, and the hiring manager the new hire will report to. A complete set is not required at the outset: when some details are missing, the skill has Claude help the user think them through.